Kwame has inherited a project folder from a departing colleague at a logistics firm. Warnings he doesn't recognise keep appearing in Claude Code, and he wants to see everything that is set up and then get rid of one obsolete check for good.

Those warnings come from hookify, a plugin in Anthropic's claude-plugins-official repository that turns markdown files into hook rules. To view all rules, he runs this command:

```
/hookify:list
```

Removal is a matter of deleting a file. Each hookify rule is stored in its own `.local.md` file in the project's `.claude/` directory, so deleting that file deletes the rule. For a rule file called `hookify.my-rule.local.md`, the command is:

```bash
rm .claude/hookify.my-rule.local.md
```

Kwame substitutes the filename of the obsolete rule. For any rule he might want again later, setting `enabled: false` in its file turns it off while keeping it.